Weeks before a product launch, a beverage startup receives a weak infringement demand, and its counsel asks whether the company should go to court first. The cease-desist skill in Anthropic's ip-legal plugin (claude-for-legal repository) lists two offensive options.

Option E, pre-empting with a declaratory judgment action or cancellation, fits when the recipient faces real business uncertainty, the claim is weak and its own forum helps. It creates a lawsuit and needs budget and leadership sign-off. The skill tells Claude to escalate to outside counsel per the practice profile and not to draft.

Option F is filing to cancel the sender's mark at the TTAB or invalidate their copyright registration. It fits when the rights themselves are vulnerable, but it is slow, expensive, public and separate from the dispute itself. It also goes to outside counsel.